`/legal-clinic:client-intake`, the intake skill in the legal-clinic plugin of Anthropic's claude-for-legal repository, does not decide whether a law school clinic accepts a case. It structures the intake conversation, writes up the client's situation and assigns a triage classification such as Urgent or Standard, but that classification is an input to triage rather than an acceptance decision. The division of labor is stated briefly in the skill itself: "Student analyzes, professor decides."